`file:get` and `file:attach` are examples of the `file:` actions that cover the Files API on a self-hosted Claude Managed Agents server, where that API is in preview. They matter to deployments that use their own authorization service: such a service needs rules for them. The two names are only examples, so the rules must address the `file:` actions as a group and not stop at this pair.